A geography teacher wants a vivid classroom demonstration and is unsure how detailed a request for a map can be. Mapbox's listing for the Mapbox connector in the Claude marketplace gives two example prompts. The first asks for a 3D terrain map of the hike from the base of Mount Fuji to the summit; clicking "Fly through" carries the viewer along the trail to the top, and otherwise the map slowly rotates around the mountain. The second plans a five-day road trip around the South Island of New Zealand, a big loop starting and ending in Christchurch, with each day as its own route, 3D terrain turned on, and an elevation profile shown when a day is clicked. Both begin "Using the Mapbox connector."